A data engineer named Fatima turned on isolation for shell commands in Claude Code so that experiments stay contained. She now plans to add a third-party extension that launches a helper program, and she expects the same protection to cover it.

That protection doesn't extend to it. The isolation she enabled is Claude Code's sandboxing, and it applies to the Bash commands that Claude runs. Her extension is a mod, a plugin whose JavaScript or TypeScript handlers run inside Claude Code with her permissions, and mods are not sandboxed. Any process that a mod starts runs outside the sandbox, even while sandboxing is on. Fatima therefore has to judge the mod on its author and marketplace. She can also run `claude plugin validate` on its directory first to list what it asks Claude Code to do.